**`tool_choice` and cache misses: two options**

`tool_choice` is one of the Claude API request settings that can make every request a prompt cache miss when its value differs from one request to the next. There are two ways to handle this. The first is to keep `tool_choice` stable across requests. The second is to place the `cache_control` breakpoint before the point of variation.